**Decision guide: which control or reference fits a Claude Code rollout question**

Administrators deploying Claude Code face several kinds of question, and restrictions on MCP (Model Context Protocol) servers answer only some of them.

*You need to set up single sign-on, plan SCIM, manage seats, or sequence the launch.* These topics are handled in the Claude Enterprise Administrator Guide (https://claude.com/resources/tutorials/claude-enterprise-administrator-guide). It treats SSO, SCIM, and seat management, and it includes a rollout playbook.

*You are deciding what the organization should enforce in Claude Code.* Treat limits on MCP servers as one option in a larger set. Permission rules, sandboxing, and other admin controls are also available to enforce, so weigh them alongside any MCP policy.

*You want to filter the MCP servers that users add.* Use `allowedMcpServers` to list permitted servers and `deniedMcpServers` to list blocked ones. If you prefer to work from the claude.ai admin console, server-managed settings can carry both keys.

*You want every user to receive a fixed server set, with servers they configure in Claude Code kept from loading.* This calls for `managed-mcp.json`, which cannot be set through server-managed settings. Place it at the system path (`/Library/Application Support/ClaudeCode/`, `/etc/claude-code/`, or `C:\Program Files\ClaudeCode\`) through MDM, GPO, fleet management, or any process with administrator privileges.

*You want to provide remote servers while users keep their own.* List them in `managedMcpServers`, which takes effect only in managed settings sources.

All of these MCP restrictions cover the servers that Claude Code loads itself, including the claude.ai connectors it fetches.